**Q: If I tell Anthropic's small-business plugin to "close the books," I assume that triggers the /close-month command, and month-end-prep is just one part of it. Is that right?**

Yes. A request to close the month or close the books routes to the `/close-month` command. The month-end-prep skill, which reconciles your ledger against payment processor settlements and builds the close packet, is the first link of that command. The order is fixed: `/close-month` runs month-end-prep first, then refreshes the forecast, then distributes the packet. So the reconciliation, the flagged items and the packet come from month-end-prep, while the forecast refresh and the distribution come from the later parts of `/close-month`.